A product manager at a tutoring company asks for "a test page before class starts," and Tomás, the engineer, is unsure what the request covers.

The first step of the Probe SDK runbook in the partner-built Zoom plugin (Anthropic's knowledge-work-plugins repository) is to confirm the integration surface. It gives him three things to settle:

1. The use case must be web diagnostics and not the meeting/session join runtime. The Zoom Probe SDK runbook covers checking devices and networks, so Tomás confirms that the page tests equipment and does not put students into the class.
2. The scope is one of three: only device checks, only network checks, or full diagnostics.
3. The renderer target, meaning where the video test is drawn, is either `video-tag` or a canvas-based renderer.

With these answers Tomás moves on to the runbook's later steps.